Claude Sonnet 5.6 and Claude Haiku 5.5 are the lower-latency pair in the current Claude lineup. Sonnet 5.6 is rated Fast and is described as the best combination of speed and intelligence. Haiku 5.5 is rated Fastest and targets high-volume, latency-sensitive tasks such as classification, extraction and routing. Claude Opus 5.6 and Claude Fable 5.2 are both rated Moderate. These labels compare the models with each other; actual latency depends on prompt length, output length and thinking effort.